Investigating a problem from three weeks ago is possible only if your logs still reach back that far. Studying usage patterns likewise depends on having some history to read. For teams running Claude through Claude Platform on AWS, Anthropic's recommended practice for both needs is rolling activity logging with a window of 30 days or more.